**Permission handling in Claude Code 2.1.208 to 2.1.211**

Claude Code, Anthropic's agentic coding tool, uses permission rules and permission modes to decide which actions go ahead and which need the user's approval. Three releases, 2.1.208, 2.1.210 and 2.1.211, each changed part of this system.

Release 2.1.208 closed a gap around catastrophic removals such as `rm -rf ~`. When a removal of that kind appeared in a command containing `$(…)`, backticks or `<(…)`, Claude Code began to prompt for it both under `--dangerously-skip-permissions` and in auto mode. This matched how the plain form of the command was treated.

Release 2.1.210 made two adjustments. The first concerned auto mode, which has a permission classifier. For external sessions, that classifier now defaulted to Sonnet 5. The choice was validated on the session's first request and then pinned for the rest of the session. The second concerned how rules are spelled. Claude Code began showing a warning at startup for permission rules of these forms:

```
Write(path)
NotebookEdit(path)
Glob(path)
```

Such rules should be written as `Edit(path)` or `Read(path)` instead.

Release 2.1.211 changed where approvals are stored. An "always allow" rule records a user's standing approval, and from this version Claude Code saved it at the repository root. The effect shows in git worktrees, which are additional working directories attached to one repository: an approval granted inside a worktree persists across sessions and across worktrees.